**I'm assuming the AI Visibility - Automations.app plugin connects to the various AI assistants and pulls their answers live. Is that how it works?**

No. According to its listing in the Claude marketplace on claude.com, AI Visibility - Automations.app is instruction-only. The listing names three things that the plugin does not have: a built-in network client, telemetry, or a live integration. What it offers is a set of 14 skills, which the listing calls evidence-based, for work such as sampled AI answer visibility, brand mentions, citations and reporting across AI assistants. The ai-visibility-baseline skill, for example, is described as working from sampled prompts and captured responses.